**I assumed I'd send my Bedrock memory store deletion to an Anthropic domain. Is that right, or does it go somewhere else?**

It goes to an AWS host. Anthropic's example for the Claude API's beta Delete a Memory Store endpoint on Amazon Bedrock targets the regional host `https://bedrock.$AWS_REGION.amazonaws.com`, where `$AWS_REGION` is a shell variable holding your AWS region. Adding the endpoint's path gives the full URL:

```
https://bedrock.$AWS_REGION.amazonaws.com/anthropic/v1/memory_stores/$MEMORY_STORE_ID
```

Here `$MEMORY_STORE_ID` is the `memstore_...` ID of the store you are removing, and the method is `DELETE`. The path begins with `/anthropic/v1`. A deletion sent to this URL can't be undone.